Four questions shape a sub-agent in the Python Claude Agent SDK. When should the orchestrating main agent hand work to it? That goes in `description`. What system prompt does it run under? That is `prompt`. Which tools may it use? `tools` holds the allowlist. Should it run on a different model? `model` overrides the choice and is optional; the Agent SDK workshop's researcher uses `"haiku"` because it is cheap and fast. All four are fields of `AgentDefinition`.

```python
"researcher": AgentDefinition(
    description="Gathers raw information about a company...",
    prompt="You are a thorough research analyst...",
    tools=[...research tools...],   # tool names go here
    model="haiku",
),
```